**Q: Does the Claude API have a message that applies for one turn only, so I don't have to delete it afterwards?**

Yes, in beta. Send a mid-conversation system message (a `role: "system"` entry inside `messages`) with the field `clear_at: "next_user_message"`, and enable the beta `mid-conversation-system-clear-at-2026-08-21`.

```json
{"role": "system", "content": "Check the test output before editing.", "clear_at": "next_user_message"}
```

The reminder is scoped to one turn and never needs removing. It works on the models and platforms that support mid-conversation system messages. Those models are Claude Opus 5, 5.6, 5.5 and 4.8; Claude Fable 5, 5.1 and 5.2; Claude Mythos 5, 5.1 and 5.2; Claude Sonnet 5.6 and 5.5; and Claude Haiku 5.5. Claude Sonnet 5 isn't supported.